**`web_search` and `web_fetch` provider support in self-hosted Claude Managed Agents**

`web_search` and `web_fetch` are the web tools of self-hosted Claude Managed Agents. After web tools are turned on, each one works only with certain values of `inference.provider`, the setting that names the service answering model calls.

- `web_search` is supported by `anthropic`, `vertex`, `foundry`, and `gateway` with the `anthropic-messages` format.
- `web_fetch` is supported by `anthropic`, `foundry`, and `gateway` with the `anthropic-messages` format.

The lists differ by one entry: `vertex` has search without fetch. Neither list includes `bedrock`.